A mobile app team is starting a ground-up redesign. Their coding agent's accumulated notes about the old app are still worth consulting, but the collection has sprawled well past its purpose, and the developer does not want redesign notes mixed into it.

Claude Managed Agents lets a session use two memory stores for this. Memory stores are the beta feature that carries agent knowledge from one session to the next. When a store has outgrown its useful scope, attach a fresh store for new content and attach the original with `read_only` access.

The agent can then read from both: it can look up how the old checkout screen worked and also consult its redesign notes. It writes only to the new store. Each store has its own limit of 10,000 memories, so the fresh one also brings a separate allowance.